The sustainability lead at a manufacturing group has three projects on her desk. One pulls carbon out of the air, one cuts emissions of highly potent pollutants, and one produces a cleaner fuel. She would prefer not to deal with a different certification system for each.

Isometric says that it covers all three kinds of work in one place. According to its listing in the Claude marketplace, Isometric brings carbon removal, superpollutant reduction, and low-carbon energy, fuels, and materials onto a single certification platform. The listing's wording is: "From carbon removal and superpollutant reduction to low-carbon energy, fuels, and materials, Isometric brings them all onto a single platform."

Her first project falls under carbon removal, her second under superpollutant reduction, and her third under low-carbon fuels, so each matches a category that Isometric names.